**Q: Since Claude writes JavaScript for a dynamic workflow, I assume that script can read my files and run shell commands directly, like any other script on my machine. Right?**

A: No. The orchestration script of a Claude Code dynamic workflow can't touch your filesystem or shell itself. Only the agents it spawns can. The script's job is coordination: it spawns subagents, holds their return values in variables, and applies logic such as filtering, loops and verification passes. If a CSV must be read or a file edited, an agent does that work. When you launch the workflow from the Agent SDK, those agents operate in your session's working directory, run in `acceptEdits` mode and inherit your `allowed_tools` list, with read-only commands auto-allowed in non-interactive runs.